The Problem Inversion Analysis is the three-page output of the Problem Inversion Strategies reference in Anthropic's Bio-Research plugin. Page 1 covers the current situation: obstacle, root cause, original plan and current capability. Page 2 applies the three strategies (unfix parameters, comparable goals, and answer to question). Page 3 gives the recommended path, with the selected strategy, new direction, why it is better, communication approach and timeline. The argument for the new path should be not just "it works" but "it's more interesting".